**Q: Anthropic keeps updating Claude, so doesn't it always know what's going on right now?**

Not necessarily. Anthropic does constantly update Claude's data, but every individual Claude model still has a knowledge cutoff, meaning the date up to which its training data extends. Claude Opus 5, for instance, was trained on data up until May 2026, and Claude Haiku 4.5 on data up until July 2025. Events or information that came along after a model's cutoff date may be unknown to that model. The ongoing data work and the per-model cutoff are both true at once, so check which Claude model you are using and what its cutoff is before assuming it has heard of something new.